**I assumed that switching to message threads in the Go SDK means writing my own tool-calling loop. True?**

No. A message thread in the Anthropic Go SDK (beta, created with `client.Beta.Messages.NewThread(...)`) can drive the SDK's tool loop for you. Call `thread.NewToolRunner(tools)`, and the runner it returns runs the tool loop over that thread, whose conversation is kept on the server so each request sends only new messages.

Two details matter when you do this. Set credentials and MCP servers on the thread when you create it rather than per call. Also, the runner shares the thread's `MCPServers` slice instead of copying it, so edits to that slice can reach later requests.